**Which skills come with the Cypress plugin for Claude?**

Six skills ship in the Cypress plugin listed on the claude.com marketplace:

- `cypress-author` creates, updates and fixes tests.
- `cypress-cloud-cli` runs the `cy-cloud` command-line tool to inspect Cypress Cloud.
- `cypress-cloud-mcp` answers questions about recorded Cypress Cloud data through the Cypress Cloud MCP server tools.
- `cypress-docs` searches the official Cypress documentation.
- `cypress-explain` explains tests and Cypress behavior.
- `cypress-tap` drives a Cypress open-mode session through `cypress tap`.

Alongside these six skills, the plugin also includes a Cypress Cloud connector that connects to `mcp.cypress.io`.